A new entry in QuickDesign's Spy Brands ad library is a public database row, visible to other users in their `spy brands` lists, and creating it sends a request to Meta Ad Library. Those two effects justify a confirmation even though the user spends no visible credits. Under the QuickDesign skill's rules, Claude lays out the step, its cost of 0 credits and its latency of ~10s in the plan summary, and gets approval through `AskUserQuestion`, before it ever calls `quickdesign spy add`.